Every campus office at a university contributes functions to one student-services assistant: housing, parking, dining, advising, athletics and dozens more. The catalog now numbers in the thousands. The developer keeps a keyword table that guesses which few functions to attach to each request, and it misses whenever a student phrases something unexpectedly.

The tool search tool on Claude Platform is built for catalogs of this size. It lets Claude work with thousands of tools by discovering them and loading them on demand, so the hand-kept table is no longer what decides which functions Claude can reach.

Tool search is a server tool, so the searching runs on Anthropic's infrastructure with no handler code in the university's application. The campus functions themselves remain client tools. When Claude calls one in a `tool_use` block, the application runs it and returns a `tool_result`.